**I have two Claude Code sessions open in different folders with nearly identical setups. Shouldn't the second one reuse the first one's prompt cache?**

It won't. In Claude Code, the prompt cache is effectively scoped to one machine and one directory. The cache works by exactly matching the start of a request, called the prefix, and Claude Code's prefix contains details of your environment. The system prompt embeds your auto memory paths, and the conversation opens by announcing the working directory, platform, shell, and OS version.

Sessions in different directories therefore build different prefixes and miss each other's cache. Similar content doesn't rescue the match, because there is no per-file or per-segment caching: a difference anywhere in the prefix means everything after it is recomputed.